Every revision of a bike-share kiosk's checkout screen takes the same detour. The designer messages a change to a developer, who edits a script that calls the Claude API, saves the returned HTML, and sends back a screenshot. Nobody plans to ship the script; it exists only so that the pair can look at options.

Claude Design fits this kind of work. It is meant for frontend design outside the API, and it provides a canvas and design tools where Claude generates designs and iterates on them interactively. The designer can work through kiosk layouts with Claude there instead of relaying each tweak through code. A getting-started article is at https://support.claude.com/en/articles/14604416-get-started-with-claude-design.

If the team later generates screens from its own application through the Claude API, the tool for better design there is system prompt guidance, such as Anthropic's sample snippet wrapped in `<frontend_aesthetics>` tags.